**In what situations would two batches of async tool results have no Claude response between them?**

Anthropic's async tool loop tutorial for the Claude Messages API hits this in two ways.

The first is an empty response. A response with no content isn't added to `messages`, and the loop carries on. The history still ends with your previous `user` results message, so the next results merge into it.

The second is a stop before storage. After an error, or after a response that stopped early, the loop exits without saving a response. The program then ends its running calls with `failed` results, and those results join the previous results message too.

In both situations, a newer result for a call overwrites the older one in that message.